**Questions about the reach of `user.interrupt` in Claude Managed Agents**

These answers cover multiagent sessions in the Managed Agents beta, where a coordinator on the primary thread delegates to subagents on child threads. Code is Python.

*Does a bare interrupt pause only the coordinator?*
No. Leaving out `session_thread_id` interrupts all threads that have not been archived, and the primary is one of them.

```python
client.beta.sessions.events.send(session.id, events=[{"type": "user.interrupt"}])
```

*How is one subagent stopped while the others continue?*
Add that thread's ID to the event.

```python
client.beta.sessions.events.send(
    session.id,
    events=[{"type": "user.interrupt", "session_thread_id": thread_id}],
)
```

*Do dynamic workflows change this?*
Yes. Open workflow runs and their threads have their own interrupt rules. Also, an interrupt that names the primary thread treats those runs and threads just as a bare interrupt does, so targeting the primary is not a way to leave open runs out of it.

*What if the target has already finished its turn?*
Nothing happens. A thread idle with `end_turn` or `budget_reached` ignores the interrupt. A terminated thread is different: naming it gets a 400 error, so a client that interrupts from a stale list of thread IDs should expect that response.

*Is an interrupt ever useful on an idle session?*
One such case involves self-hosted environments. If a worker claims a work item and fails it, for instance on a memory-store mount error, the session is left `idle`. A `user.interrupt` then puts the work back in the queue, and the next worker claim retries it.